**Runbook: auditing workspace rate limit overrides**

*Purpose.* Confirm that each workspace's Claude API rate limits match what provisioning automation intended. An override is a limit value stored on a workspace, as opposed to one that the workspace inherits from its organization. The Rate Limits API, part of the Admin API, supports this audit.

**Step 1. Find the workspace accessor.** In the Anthropic Python SDK it is `client.organization.workspaces.rate_limits`. TypeScript uses `client.organization.workspaces.rateLimits`, C# and Go use `client.Organization.Workspaces.RateLimits`, Java uses `client.organization().workspaces().rateLimits()`, PHP uses `$client->organization->workspaces->rateLimits`, and Rust uses `client.organization().workspaces().rate_limits()`.

**Step 2. Choose the view.** The default response holds overrides only, which suits a check of what automation wrote. In that view every limit's `source` is `{"type": "workspace"}`. To see inherited values too, pass `include_inherited=true`. Those values arrive with `source` set to `{"type": "organization"}`.

**Step 3. Join the results to your expected values.** Each entry covers one rate limit group, identified by its `group` object. Match on the `id` inside `group`, which is identical on every workspace override and in every organization and never changes. Don't join on the entry's own `id`, since it differs from one organization to the next. Don't join on `models` either, because that list changes when Anthropic moves a model to another group.

**Step 4. Correct differences in code.** The same API sets and clears each workspace's limits, so provisioning automation can make the correction without anyone editing values in the Claude Console.

**Step 5. Check headroom (optional).** Pull past usage from the Usage and Cost Analytics API and compare it with the configured limits.